Before a university lab adds any tool, its research software engineer writes a short inventory of what the tool brings with it. This time the tool is a helper for configuring and debugging the lab's chat agent, and she wants an exact count of its parts.

The tool is claude-tag-troubleshoot, a Claude Code plugin in Anthropic's anthropics/claude-tag-plugins repository that helps users set up and debug @Claude, the agent that responds when tagged in a connected chat surface. It includes two skills and one command.

The first skill, `config-guide`, is a reference for how @Claude is configured. The second, `debug-plugins`, is a diagnostic that determines which configured plugins and skills loaded, which failed, and why. The single command runs the second skill against the current session:

```
/claude-tag-troubleshoot:debug-plugins
```

Her inventory therefore has three entries: `config-guide`, `debug-plugins`, and the command `/claude-tag-troubleshoot:debug-plugins`.